Someone who uses an official e-mail address, posts through an official social media account, or serves as an appointed representative at an event, online or offline, is representing the community. A person officially representing it in public spaces remains bound by the community's rules, which are also in force within every community space. This reach is defined under the heading "Scope" in the Code of Conduct of the anthropics/claude-tag-plugins repository.